**`"shell": "powershell"` on a command hook**

`"shell": "powershell"` is a field on a Claude Code command hook that makes that individual hook run in PowerShell on Windows. Claude Code picks the executable itself: it auto-detects `pwsh.exe`, which is PowerShell 7 and later, and falls back to `powershell.exe` for Windows PowerShell 5.1.

```json
{
  "type": "command",
  "shell": "powershell",
  "command": "Write-Host 'File written'"
}
```